**How cma-dispatcher notices a worker's exit**

Knowing when the `worker` container in a sandbox pod has exited matters to `cma-dispatcher`, Anthropic's process that polls a CMA environment's work queue and hands each session's work item to a pod. After a restart, for example, it keeps observing a pod whose worker is still running. The Kubernetes permission that lets it see the exit is the `watch` verb on the `pods` resource.